The AI maturity curve is a four-level model in Anthropic's guide "The AI Investment Firm". Its levels, in order, are individual tasks, team workflows, department KPIs (key performance indicators) and core business processes. Anthropic offers the model so that an investment firm using Claude can see where it stands today and what it needs to do to reach the next level.